**`makeColors` as a test for a refused theme**

`makeColors` is the function that builds a theme from a few hex colors for a Claude Code mod that colors the Desktop app's Code tab. It also reveals whether the app refused the theme. Ask Claude to run the mod's `makeColors` call and look for two signs: the call throws an error, or its `problems` list holds an entry that starts `Desktop won't paint this theme`. Either sign means the theme needs fixing, so have Claude fix it. For a mod that you installed, send Claude's findings to the mod's author.